To see what they need to know before an upcoming meeting and join it from the phone's Home Screen, a user can send Claude this request: "Make me a Home Screen widget with my next meeting, what I need to know for it, and a button to join." That wording is Anthropic's own sample prompt for the meeting prep example among the Claude widgets it showed on December 14, 2026. The widget pictured with it displayed a Budget review meeting, a Join button, two notes and a location.